`SESSION_INGRESS_URL`, `CLAUDE_RUNNER_API_BASE_URL`, and `CLAUDE_CODE_RUNNER_FORWARDER_ORIGIN` are address variables in the wrapper environment of a Claude Code self-hosted runner (public beta on Team and Enterprise plans). The first two give the Anthropic API address for session-scoped calls, and wrappers receive `CLAUDE_RUNNER_API_BASE_URL` from runners on v2.1.339 or later. The third, when set, is the address of the runner's proxy-authorization listener and requires v2.1.339 or later on runner and child. A wrapper script that rebuilds the environment of the child Claude Code process must carry all three over.